**Q: Our admin turned on write tools for Microsoft 365. What can Claude do now? Can it email a PDF to a client?**

It can't send the PDF. Write tools in Claude's Microsoft 365 connector don't currently support attachments, so Claude can't send, forward, or draft emails that have them. With a work or school account and write tools enabled, Claude can:

- Draft, send, and organize email, including categories, inbox rules, and automatic replies.
- Create, update, and delete calendar events, and send invitations to attendees.
- Create and update files in OneDrive and SharePoint.
- Send a Teams chat message, post or reply in a channel, or start a new chat.

Write tools are also subject to per-user limits.